Claude Sonnet 5.5 integrations can break when pointed at Claude Sonnet 5.6, released on December 21, 2026. The examples Anthropic gave were code that turns thinking off and code that edits a conversation's system prompt, tools, or earlier messages. Claude Sonnet 5.6 also sends thinking summaries, the summaries of its reasoning, after the reasoning ends, so a live display needs another progress indicator. Anthropic directed developers to the Claude Sonnet 5.6 migration checklist as the step before switching.